Stored log files set up for Claude Desktop on third-party (3P) may turn out to contain entries from unrelated applications. This is expected, because the files collect whatever arrives in the OpenTelemetry Collector pipeline that feeds them, whichever application sent it. The files come from adding one of two exporters, the file exporter for a folder or the S3 exporter for a bucket, to the collector's logs pipeline while keeping the existing exporters in place.